The login system at a dry cleaning franchise has its issuer URL on one host and hands out tokens from a different host. The operator of the self-hosted Claude Managed Agents server has so far allowed only the issuer's host and the MCP server for the pickup agent.

One entry is missing. For workload authorization grants (WAG, in beta), where the server trades a signed grant for a per-agent OAuth token, `mcp.allowed_hostnames` must cover the host and port of three things: the MCP server, the authorization server, and its token endpoint. A single entry such as `login.example.com:443` serves the last two only when the issuer URL and the token endpoint share that host, so this franchise adds the token endpoint's host and port.

The token endpoint must stay out of `agent_identity.direct.audiences`, because an MCP server could offer an agent token there as a grant.